`interleaved-thinking-2025-05-14` is the beta header that enabled interleaved thinking at its Claude API launch. Anthropic released the feature in beta on May 22, 2025, the same day as Claude Opus 4 and Claude Sonnet 4. Interleaved thinking lets Claude think in between tool calls. The header value to send at launch was:

```
interleaved-thinking-2025-05-14
```